Voice mode in the Claude apps, where you speak to Claude and hear its replies, can be combined with typing inside one conversation. You can move from text to voice or from voice to text, and the earlier context carries over, so nothing is lost at the switch. This helps when a chat begins at the keyboard and you want to continue hands-free, or when something specific, such as a URL or a piece of code, has to be typed partway through.